**Decision guide: one agent or several?**

A financial institution that plans to deploy Claude in Bedrock can use three questions to choose between the single-agent deployment model and multi-agent orchestration. The answers follow Anthropic's financial services guide to building autonomous AI agents.

**1. Is this the institution's first production agent?**
If so, the guide points to the single-agent deployment model, a pattern that focuses on one specific use case. The guide describes it as perfect for a first production agent. Its advice is: "Start here to prove value before scaling."

**2. Does the work match a single-agent use case?**
The guide lists three kinds of work for this model:
- investment research support
- compliance checking
- customer inquiry handling

A team whose goal is to handle customer inquiries, for example, has a use case that the guide places under the single-agent model.

**3. Is the problem complex enough to call for collaborating specialists?**
Multi-agent orchestration is the guide's scale-up pattern. It enables sophisticated workflows in which specialized agents work together on complex financial problems. The guide's examples are:
- comprehensive due diligence
- multi-asset portfolio optimization

**Applying the questions**
Consider an institution that has no agent in production and is interested in both compliance checking and comprehensive due diligence. Compliance checking is one of the guide's single-agent use cases, while comprehensive due diligence is one of its multi-agent examples. Following the guide's order, the institution would deploy a single agent for compliance checking first, prove its value, and then consider multi-agent orchestration for the due diligence work.